**I thought batch pricing for Claude was something you had to work out yourself, since the headline numbers are only input and output. Is the discount written down anywhere?**

It is. The Pricing page at https://platform.claude.com/docs/en/about-claude/pricing is the full price list for Claude, and batch discounts are part of it, alongside the prompt caching rates.

The headline figures you have seen are base prices per million tokens (MTok). Requests sent through the Batch API are 50% off. Take Claude Mythos 5.1, the model available only to organizations verified through Anthropic's verification programs: its base prices are $10 / MTok for input and $50 / MTok for output, and the Batch API's 50% discount applies to both input and output.